**A reply that is sometimes an object and sometimes a list**

Yuki's inventory server reads the model reply that the client app hands back. The code worked for plain answers, then failed when the model asked for two stock lookups at once. She would also like to log which model answered.

A result in Model Context Protocol (MCP) Sampling, where servers request generations via the client, contains `role`, `content`, `model` (the name of the model that generated the message) and `stopReason` (why sampling stopped, if known). The `content` is either a single block, such as one text response, or an array of one or more blocks, such as multiple tool uses or mixed content. Yuki handles both shapes and logs `model`.

Sampling is deprecated as of protocol version `2026-07-28`. New implementations should not adopt it, and existing ones should migrate to LLM provider APIs.